A routing service that sends one request, reads the answer and discards the exchange never hands old model output to a second account. The same goes for an agent that resumes its saved sessions from the account that started them. Neither design stores a conversation and then replays it through a different account, so neither is touched by the rule that confines Claude Haiku 5.5 thinking blocks (the `thinking` content blocks in a response) to the producing account or an account linked to it.